Does an unverified organization miss out on a stronger model? Not in capabilities, limits or per-token price, because the verified-only models have publicly available counterparts. Claude Fable 5.2 is the same model as Claude Mythos 5.2 (`claude-mythos-5-2`), which requires verification through an Anthropic program like the Cyber Verification Program. One release back, Claude Fable 5.1 corresponds to the verified-only Claude Mythos 5.1 (`claude-mythos-5-1`), except that the Mythos version has its check on edited conversation history enforced by default on Foundry, Vertex and the Claude API.